**Q: Hi! I just exported Realized Gains & Losses from TRES Finance. What tabs should I expect, and what will Claude count in the raw rows?**

A: The report (type code `EXTENDED_RAW_TRANSACTIONS`) has Summary Per Year, Summary Per Asset, Summary per Tx Activity and `raw_data` tabs. Summary per Tx Activity breaks results down by classification, such as trade, transfer or fee. For `raw_data`, the playbook in the TRES Finance plugin's `tres-report-analyzer` skill tells Claude to report the total transaction count and the date range covered, the largest single transaction by fiat value, and total realized gains versus losses. Two data-quality counts complete the list: transactions missing cost basis data and unclassified transactions.